An app that talks to Claude through Apple's Foundation Models framework may want to ask for an API key when a request has no credential. With the beta Claude for Foundation Models package for Swift, the place for that prompt is a `catch` clause that matches `ClaudeError.missingCredential`. The clause sits after the `do` block that calls the `LanguageModelSession` and before the general `catch`:

```swift
do {
  let response = try await session.respond(to: "Plan a 4-day trip to Buenos Aires.")
  print(response.content)
} catch ClaudeError.missingCredential {
  // Ask for an API key here.
} catch {
  // Foundation Models errors and transport errors.
}
```